**Q: My company has Claude for Work, and I also use Claude Code on my own Max account. Do the Anthropic Privacy Center steps for deleting or renaming a conversation cover both?**

They cover only your personal account. The Privacy Center's instructions for deleting or renaming a conversation are written for consumer products such as Claude Free, Pro and Max, and they include Claude Code when it is used with an account on one of those plans. Your Max account therefore falls within their scope. Claude for Work is a commercial product, as is the Anthropic API, and Anthropic documents its commercial products separately, so consult that documentation for your company account.